**An Anthropic marketplace plugin that the Claude Tag API refuses**

Coming from one of Anthropic's marketplaces doesn't settle whether a plugin can join a Bundle. Your organization may have hidden that marketplace, which breaks the Marketplace condition. The plugin may also be one that needs a step in claude.ai first, either adding the marketplace or approving the plugin; that is the Approval condition. A member's personal plugin is never eligible, because the Owner condition admits only organization-owned or Anthropic-published plugins. All three are enforced by Update Bundle Plugins in the beta Claude Tag API for Claude Enterprise organizations, through `400` with `plugin_not_available`.